**Can I parse structured output without checking anything first?**

*My understanding is that structured outputs always match my schema, so I pass the response straight to a JSON parser. Any reason to change that for Claude Sonnet 5.6?*

Yes. In rare cases a response doesn't match the schema, and on Claude Sonnet 5.6 such a response can carry the stop reason `schema_enforcement_failed`. Claude Sonnet 5.5 never returns that value, so older code likely has no branch for it. It applies to both structured outputs and strict tool use in the Claude API. Check the stop reason and handle the failure before you parse JSON or run a strict tool call. Amazon Bedrock behaves differently: it returns an error in place of this stop reason.